**`"strict": True` on multiple tools**

`"strict": True` is set on each tool definition in the `tools` array of a Claude API request, and it makes that tool's inputs follow its JSON Schema. For a reliable multistep agent, give every tool its own `input_schema`, `required` list and `"additionalProperties": False`. This Python array defines two strict tools for trip planning:

```python
tools = [
    {
        "name": "search_flights",
        "strict": True,
        "input_schema": {
            "type": "object",
            "properties": {
                "origin": {"type": "string"},
                "destination": {"type": "string"},
                "departure_date": {"type": "string", "format": "date"},
                "travelers": {"type": "integer", "enum": [1, 2, 3, 4, 5, 6]},
            },
            "required": ["origin", "destination", "departure_date"],
            "additionalProperties": False,
        },
    },
    {
        "name": "search_hotels",
        "strict": True,
        "input_schema": {
            "type": "object",
            "properties": {
                "city": {"type": "string"},
                "check_in": {"type": "string", "format": "date"},
                "guests": {"type": "integer", "enum": [1, 2, 3, 4]},
            },
            "required": ["city", "check_in"],
            "additionalProperties": False,
        },
    },
]
```